**Q: As I understand Anthropic's AI-native SDLC playbook, the agent stops at the production gate, and it's on both sides of code review. Have I got that right?**

A: Both points are right. For Stage 5, Deploy, the playbook states that review runs in both directions, that governance is enforced as the agent acts, and that the agent "does everything up to the production gate and nothing past it." In the PR review play, Claude reviews incoming pull requests against the organization's policies and also addresses review comments on its own. Every PR gets an identical set of review passes, with findings ranked by severity. Human reviewers then focus on intent and risk: whether the change does what the plan intended and whether its risk is acceptable.